**Q: I'm new to Terraform and to Anthropic's provider. I already have an RBAC role in my organization and just want my configuration to read it. How do I do that?**

Use the `anthropic_beta_rbac_role` data source in the Anthropic Terraform provider (`anthropics/anthropic`, currently in public beta). A data source is a Terraform block that looks up an existing object, and this one reads a single RBAC (role-based access control) Role. It has exactly one required argument, `rbac_role_id`, a String that holds the ID of the role you want.

```hcl
variable "role_id" {
  type = string
}

data "anthropic_beta_rbac_role" "example" {
  rbac_role_id = var.role_id
}
```

Nothing else has to be set in the block. The lookup takes the role's ID, so have that value ready before you write it.